A travel company reaches Claude through Claude Models on Google Cloud (Anthropic managed). Its itinerary writer calls the Messages API, and its trip-research agent runs on Managed Agents. Both produce long text that customers wait on, and the lead developer would like one model that writes faster in both.

Fast mode does this by running the same model at up to 2.5x higher output tokens per second, at premium pricing. On this platform, the Messages API has it available for Claude Fable 5.2, Claude Mythos 5.2, Claude Opus 5.6 and Claude Opus 5.5. Managed Agents has it available for Claude Opus 5.6 and Claude Opus 5.5.

The two Opus models appear on both lists, so either one meets the goal. The itinerary writer sets `speed: "fast"` on each request, and the research agent sets `speed: "fast"` on its model object.